**The first lines of a C# program that talks to Claude**

Kofi writes small console utilities for a print shop. He has installed the `Anthropic` NuGet package (version 10 or later, the official Anthropic SDK for C#) and is looking at an empty file, unsure what to import and how to construct the object that sends requests.

A minimal program starts with three namespaces and a client:

```csharp
using System;
using Anthropic;
using Anthropic.Models.Messages;

AnthropicClient client = new();
```

The imports are `System`, `Anthropic` and `Anthropic.Models.Messages`. The client is an `AnthropicClient`, created here with `new()` and no constructor arguments. With those lines in place, Kofi builds a `MessageCreateParams` object describing his request, passes it to `client.Messages.Create`, and prints the result from the Claude API with `Console.WriteLine`.